**The persistent session behind the bash tool**

A persistent session is a single bash process that the application keeps alive across calls to Claude's bash tool on the Claude API. Keeping it running preserves environment variables and the working directory from one command to the next. In this Python list of commands, all run in the same session, the last one still executes in `/tmp` because of the earlier `cd`:

```python
commands = [
    "cd /tmp",
    "echo 'Hello' > test.txt",
    "cat test.txt",  # The session is still in /tmp
]
```